**Many questions, one upload**

Employees ask different things about the same handbook, so only the question text needs to change between requests. With the Anthropic Python SDK, upload the handbook to the Claude API's Files API once, then pair its file ID (in a document block) with each new question (in a text block) and send both through `client.messages.create()`:

```python
import anthropic

client = anthropic.Anthropic()

with open("handbook.pdf", "rb") as f:
    file_id = client.files.upload(file=("handbook.pdf", f, "application/pdf")).id

def ask(question):
    content = [
        {"type": "document", "source": {"type": "file", "file_id": file_id}},
        {"type": "text", "text": question},
    ]
    return client.messages.create(
        model="claude-opus-5-5",
        max_tokens=4096,
        messages=[{"role": "user", "content": content}],
    )

leave = ask("How many weeks of parental leave do employees get?")
vacation = ask("Can I carry unused vacation days into next year?")
```